"What will testing these ideas cost me?" is the first thing the maker of a subtitle-translation plugin wants to know after `/claude-api latency-optimize` lists changes that fit his code. Timing those changes spends real Claude API money, so they need his approval.

The approval request arrives in a set position. First come the findings. Next is the one `AskUserQuestion` call, the multiple-choice prompt about restrictions: cost per task, quality drop, latency metric and which requests. Only after he answers does the workflow ask him to approve the spend, with a price worked out from those answers. That request ends the turn.

The order has a practical reason: a spend request printed ahead of the `AskUserQuestion` call never gets a reply. Until he says yes, nothing billed runs.